**Q: I want to send a whole novel with my Claude API requests. Are there real timings showing how much prompt caching speeds that up?**

Yes. The Claude Cookbook prompt caching tutorial, published August 14, 2024, timed three Python SDK calls to `claude-sonnet-4-5`, each sending the roughly 187,000-token text of Pride and Prejudice and asking for the book's title. Prompt caching stores prompt context so that later calls can reuse it.

| Call | Time |
|---|---|
| No caching | 6.86s |
| First cached call (created the cache) | 5.96s |
| Second cached call (read the cache) | 3.66s |

Dividing 6.86 by 3.66 gave a 1.9x speedup. The test deliberately asked for a very short answer, because prompt caching only affects input processing time.